A 400 error after pointing PHP thinking code at Opus 4.7 or later, Sonnet 5 or later, or a Fable or Mythos 5/5.1/5.2 model can come from a fixed thinking budget. Those Claude models no longer support the form shown here, and Opus 4.6 and Sonnet 4.6 mark it as deprecated:

```php
thinking: ['type' => 'enabled', 'budgetTokens' => N],
```

With the Anthropic PHP SDK, code for any of these models should drop `budgetTokens` and send `thinking: ['type' => 'adaptive']`, which lets the model decide its amount of thinking dynamically.